**Troubleshooting: no `enforcement_status` on a user profile response**

User profile responses on Claude Platform normally include two fields. `enforcement_status` summarizes whether Anthropic has restricted or banned the profile, and `enforcement_actions` lists the open restrictions and bans.

**Symptoms.** A response contains neither field, or listing profiles with the `enforcement_status[]` filter returns a `400`.

**Cause.** The request's `anthropic-beta` header contains `user-profiles-2026-09-04` or an earlier user profiles beta. Those betas omit both fields and make the filter fail.

**Fix.** Take the user profiles beta out of the header and leave your other betas in it. If you never set the header yourself, look at the namespace you call: some releases of the beta namespace insert a user profiles beta automatically. Switch to the non-beta form.

| SDK or tool | Call | Instead of |
| --- | --- | --- |
| Python | `client.user_profiles` | `client.beta.user_profiles` |
| TypeScript | `client.userProfiles` | `client.beta.userProfiles` |
| C#, Go | `client.UserProfiles` | `client.Beta.UserProfiles` |
| Java | `client.userProfiles()` | `client.beta().userProfiles()` |
| PHP | `$client->userProfiles` | `$client->beta->userProfiles` |
| Rust | `client.user_profiles()` | `client.beta().user_profiles()` |
| CLI | `ant user-profiles` | `ant beta:user-profiles` |

**A different problem on AWS.** On Claude Platform on AWS the fields can be present and still miss an action. A profile may show an open action, or it may read `unrestricted` with an empty `enforcement_actions` while one is open, so don't depend on them there.